**Tuning Claude for Legal to a team's practice**

Five signed MSAs (master services agreements), a playbook and an escalation matrix are the inputs that, by the claude-for-legal README's account, make the review skills noticeably sharper when supplied to `/commercial-legal:cold-start-interview`. Anthropic ships the Claude for Legal plugins as reference templates, and all their other skills draw on a practice profile. That profile is written by a step that asks about the practice and reads seed documents: the cold-start interview, which should be run before anything else in a plugin.